Lucía's client code guesses what kind of reply a server sent by probing for fields: if one key exists it tries this parser, otherwise that one. The guessing breaks whenever a server adds extra keys.

The Model Context Protocol (MCP) 2026-07-28 schema gives her a direct signal. The `resultType` field of `Result` is a string that indicates the type of the result, so the client can determine how to parse the result object. `InputRequiredResult`, which a server sends when it needs additional input, inherits this field and uses `"input_required"` in the schema's examples.

Servers implementing protocol version 2026-07-28 MUST include `resultType`, so Lucía reads it first and chooses her parser from its value. Servers on earlier protocol versions do not send the field, and for those her client must treat the absent value as `"complete"`.